**Following an MCP Inspector load test over time on the command line**

During a command-line load test, the MCP Inspector writes a progress line to stderr every 5 seconds unless told otherwise. The spacing is changed by passing a number of seconds to `--load-progress`. To see the run broken into time buckets as well, have it reported as a time series, with the bucket length in seconds passed to `--load-interval`. Neither option is valid without `--load`.